A security architect reviewing a proposed automation asks a simple question: the statements come from another system, so why should the agent that checks them believe what is inside those files?

The Statement Auditor managed-agent template in anthropics/financial-services does not assume that they are safe. It treats generated statements as untrusted, because the upstream system that produces them is out of scope. To contain that input, it uses three-tier isolation, in which each tier has its own tools and connectors. The tiers are `statement-reader`, `reconciler` / Orchestrator, and `flagger`. Only `statement-reader` touches the untrusted documents. The `reconciler` / Orchestrator tier holds the read-only `nav` connector, and `flagger` is the Write-holder. The tier that opens untrusted statements is therefore separate from the tiers that have a connector or can write files.